**I'm streaming a structured outputs response with the Claude Java SDK and trying to deserialize each event as it lands. What's the right approach?**

Wait for the whole response. Structured outputs do work with streaming, but the response arrives spread over stream events, and you have to accumulate all of it before deserializing the JSON.

The Claude Java SDK provides `MessageAccumulator` for this, and it collects the JSON strings from the stream. After accumulation is finished, call `MessageAccumulator.message(Class<T>)` with your schema class. That call converts the accumulated `Message` into a `StructuredMessage`, which deserializes the JSON into your Java class automatically. The class must be top-level or a `static` nested class so that Jackson can instantiate it.